**The claude-quickstarts review crew runs in auto mode, so I assume its published benchmark numbers came from auto mode as well. Correct?**

They didn't. The authors' benchmark runs of the pull request review crew, on 98 pull requests, used the dontAsk permission mode. They did one run of the default setup in auto mode, and it matched the dontAsk results.

Auto mode can change the cost, depending on where commands are checked. Where Claude Code runs its own classifier to check them, that classifier added about $0.74 a pull request in the authors' run. Where the server does the check, it's free. The data for that run is in `results/auto_run.json` in the `pr-review-crew` folder.